The owner of a two-person coffee roastery codes on weekends and wants a helper that writes tidy scripts for her roast logs. She needs one place to state which model it uses, how it should behave and what it may do.

In Claude Managed Agents (beta), that place is an agent, which defines the model, system prompt and available tools. The quickstart's coding agent in the Python SDK is a ready starting point:

```python
from anthropic import Anthropic

client = Anthropic()

agent = client.beta.agents.create(
    name="Coding Assistant",
    model="claude-opus-5-6",
    system="You are a helpful coding assistant. Write clean, well-documented code.",
    tools=[
        {
            "type": "agent_toolset_20260401",
            "configs": [
                {"name": "web_search", "enabled": False},
                {"name": "web_fetch", "enabled": False},
            ],
        },
    ],
)

print(f"Agent ID: {agent.id}, version: {agent.version}")
```

`agent_toolset_20260401` enables the prebuilt tools, here with both web tools off because writing a short script doesn't use the web. The result carries `agent.id`, which a session later references, and `agent.version`.